**The tourism chatbot that kept browsing**

A city tourism office runs a visitor chatbot on the Claude API and wants it to answer only from the office's own event calendar for a while. The admin switched off the one Claude Console option she noticed that mentioned URLs, waited an hour, and found the bot still pulling in web pages.

She had turned off **Allow images and PDFs by URL**. That setting governs images and PDFs sent with a `url` source, and it is not the control for the bot's browsing. Web search, web fetch and the MCP connector each have a separate setting on the same **Capabilities** page (platform.claude.com/settings/capabilities), so she needs to look at those instead.

While the setting she changed stays off, any Messages API request containing a `url`-sourced image or PDF fails with `organization_media_urls_disabled`.